An infrastructure engineer named Hana manages several cloud environments from one repository. She asks Claude Code to clean up old configuration files in auto mode, and a colleague asks what stops the agent from tearing down a whole environment along the way.

The answer arrived in Claude Code 2.1.183 as part of its auto mode safety improvements. Auto mode blocks three teardown commands unless the user asked for the specific stack:

```bash
terraform destroy
pulumi destroy
cdk destroy
```

The condition concerns the particular stack being destroyed. Hana's request to clean up configuration files names no stack for destruction, so these commands are blocked. The exception applies only when she has asked for that specific stack. The rule covers Terraform, Pulumi and CDK, and it shipped in the same release that began blocking destructive git commands such as `git reset --hard` in auto mode.